While deleting hand-written header code from a wedding-speech assistant, a developer pauses. The app now uses one of Anthropic's official client SDKs, and its Developer API key is scoped to the organization. Is every header line safe to remove?

Most are. A client SDK for the Claude API sends the authentication header, `anthropic-version` and `content-type` automatically. One line must stay: with a Developer API key scoped to the organization, `anthropic-workspace-id` is required, and the SDK leaves it to the developer to pass.

The value is the ID of the workspace that the request runs in, for example:

```http
anthropic-workspace-id: wrkspc_01AbCdEfGhJkLmNpQrStUvWx
```

The speech assistant should substitute its own workspace's ID for the sample. The requirement is tied to the key's organization scope, and it holds equally for SDK calls and direct HTTP requests.